Authoritative sources are what make the Claude for Legal plugins work best, according to Anthropic, and so the project asks outside providers to bring their systems in through MCP (Model Context Protocol) connectors. Six kinds of system are named: legal data sources, research tools, contract lifecycle management (CLM) systems, document management systems (DMS), eDiscovery platforms and practice management systems. Both builders and operators of such systems are welcome to contribute. The invitation appears in CONNECTORS.md in the anthropics/claude-for-legal repository on GitHub.